**Q: Can Claude log in to websites for me without me typing my password every single time?**

Yes, through a feature called saved logins. You store a website username and password, and Claude uses them to sign in for you when it works in its browser. A username and password pair is what you can save.

Availability is limited for now. Saved logins are in beta and are rolling out gradually on the Pro, Max, and Ultra plans in the US. Because the rollout is gradual, being on one of those three plans in the US doesn't guarantee that the feature has reached your account yet.